Omar administers Slack for a manufacturer whose divisions each have a workspace in one Slack Enterprise Grid. He wants his Terraform tooling to identify the channel, and the workspace it sits in, when a Claude setting points to a channel under another workspace.

The Anthropic Terraform provider, in public beta, covers this in the `anthropic_beta_claude_tag_slack_workspace` data source, whose `sources` block names the settings level each value comes from. Under `sources.enabled` and `sources.environment_id`, the `slack_grid_channel` level holds a `slack` block with Slack's own identifiers for the channel under that other workspace:

- `channel_id` (String) is Slack's identifier for the channel, starting with `C` or `G`, such as `C0456EFGH`.
- `workspace_id` (String) is Slack's identifier for the workspace the channel is in, starting with `T`, such as `T0123ABCD`.

Omar reads them at paths such as `sources.enabled.slack_grid_channel.slack.channel_id` and `sources.environment_id.slack_grid_channel.slack.workspace_id`.